**Checklist before bumping `com.anthropic:anthropic-java`**

Run through these four checks when you upgrade the Anthropic Java SDK.

1. **Is the major version changing?** Each request to the Claude API uses an API version, and the Java SDK picks the one that was current when its major version came out. A new major SDK version is how you move to a new API version. Version 3.0.0 was the first to use `2026-10-21`, so an upgrade from an earlier major version to 3.x changes the API version of your requests.

2. **Is it only a minor bump?** Test anyway. The package generally follows SemVer, yet a minor release may include backward-incompatible changes of two kinds: changes to internals that are technically public but not meant or documented for external use, and changes not expected to touch the vast majority of users.

3. **Where do raw strings stand in for typed values?** Search for `of(` calls on enum-like classes such as `Model`, and for `String` arguments to builder methods. Builder methods that accept these types often have a `String` overload that calls `of(...)` internally, so the model line below counts too:

```java
import com.anthropic.models.messages.MessageCreateParams;

MessageCreateParams params = MessageCreateParams.builder()
    .model("some-new-model") // equivalent to .model(Model.of("some-new-model"))
    .maxTokens(1024L)
    .addUserMessage("Hello, Claude")
    .build();
```

4. **Does the new release define constants for those strings?** If so, switch to them. Strings and `of(...)` exist mainly for undocumented values, or for values you need while waiting on an SDK release that supports them. A constant such as `Model.CLAUDE_OPUS_5` brings auto-complete and deprecation warnings.